Unfilled forms, unpressed buttons and failed workflows are what follow when a computer use agent's clicks land in the wrong place. Anthropic's top remedy for the Claude 4.6 family and Claude Opus 4.7 is to pre-downscale each screenshot, that is, to shrink it before it goes to the API. Anthropic ranks this above every other single optimization in impact. The reasoning appears in "Best practices for computer and browser use with Claude" (May 13, 2026), which treats click accuracy as the foundation of an integration.